Chen, a technical writer who maintains a documentation repository with Claude Code, ran `/context` and saw his usage broken down by category. The categories tell him roughly where the space went, but he wants to go one level deeper and see individual files.

In Claude Code's fullscreen mode, adding `all` to the command shows the per-file list:

```
/context all
```

The context window holds everything Claude knows about the session, and files take up part of it. Plain `/context` gives the live breakdown by category with optimization suggestions. When Chen is working in fullscreen mode, `/context all` is the form to run for the file-by-file view of that usage, which lets him look at specific files and not only at category totals.